**When Chat and Cowork unified data begins**

For each member of a Claude Team organization, Chat and Cowork unified data starts on the day that member first gets access to the new unified Claude experience, which combines chat and Cowork in a single conversation. The reporting line is not filled in backward. Whatever the member did before that day remains under Chat or under Cowork, where it was first reported.